**pdfplumber in the `pdf` skill's quick reference**

pdfplumber is a Python library that the quick reference table of the `pdf` skill names as the best tool for two extraction tasks. The skill belongs to the research-agent demo in the anthropics/claude-agent-sdk-demos repository. Its table pairs text extraction with `page.extract_text()` and table extraction with `page.extract_tables()`, both of which are called on a page of an opened PDF.

```python
import pdfplumber

with pdfplumber.open("document.pdf") as pdf:
    for page in pdf.pages:
        text = page.extract_text()
        print(text)
```